Two SaaS contracts can both carry a 12-month liability cap and still put the parties in completely different positions. One may limit only direct damages and leave consequential damages uncapped, while the other sets an aggregate limit. Because of that gap, a review should ask whether the cap covers all liability or just direct damages, and spell out both treatments. Claude is given this instruction as step one of the liability cap decision procedure in the saas-msa-review skill, part of the commercial-legal plugin in Anthropic's claude-for-legal repository.